**`/theme` in a Claude Agent SDK session**

`/theme` is a built-in Claude Code command that needs an interactive terminal, so it isn't available in a Claude Agent SDK session. Starting a prompt with it returns a fixed result and spends no model turn. Other built-in commands that exist in Claude Code but are unavailable in the session are handled this way too.

```text
/theme isn't available in this environment.
```